**Does a `.claude/skills` folder in a repo do anything in self-hosted Claude Managed Agents? One showed up in a Git repository that our sessions use, and we're upgrading from 0.18.0 to 0.20.0.**

It does after the upgrade. Release 0.20.0 tells agents to follow the skills in a repository's `.claude/skills`, so the folder that you found contains instructions that agents in those sessions are told to follow.

That makes commit access matter: a person who can commit to the repository can change those skills. For each Git repository that your sessions use, check who can commit before the maintenance window, and look at what's in the folder that appeared.